**Save limits for Claude's file transfers**

File transfers with connectors (beta) let Claude save files from a connected app at up to 500 MB each and up to 10 files at a time. Most files have five minutes to download. Claude Code adds `.bin` or `.txt` to the names of some file types it saves, such as `.html`. To open one of those files, rename it.